A Claude Code cloud scheduled task, a saved configuration that runs autonomously in the cloud and was formerly called a routine, has its reach set by three things. The first is the repositories you select. The second is the environment's network access and variables. The third is the connectors you include. Scope each of the three to what the task needs. Cloud scheduled tasks in Claude Code are in research preview.